One minute after a turn finishes, by default, is how long a sandbox keeps running in self-hosted Claude Managed Agents on Docker Compose. When it stops, the session's `/workspace` files remain for the next sandbox to find. An operator who wants sandboxes to linger longer between turns, or to shut down sooner, changes the `.env` variable `CMA_SANDBOX_MAX_IDLE`.